Computer use in Claude Code is a capability that lets a person direct Claude to operate desktop apps by clicking and typing in them. It applies to the apps that the person approves. Anthropic announced it on December 4, 2026 as a beta for Team and Enterprise plans, rolling out gradually to eligible organizations.